**Time-sensitive support and retrieval: the StubHub case**

Customer support in ticketing differs from support in traditional e-commerce because the deadlines are unforgiving. Anthropic's case study of StubHub, the live events marketplace, explains that people who contact support are often only hours or minutes away from their event, so a delayed reply can mean a missed concert. StubHub had to shorten response times sharply while keeping service quality high on matters such as order tracking, ticket access and last-minute policy questions. Traditional support models could not meet those demands.

That problem shaped what StubHub wanted from an AI model. Timothy Addison, the company's Engineering Org Chief of Staff, listed three needs: understanding complex customer requests, pulling the right information from internal systems instantly, and delivering resolutions that match the quality of StubHub's human agents. According to the case study, Claude stood apart in StubHub's testing because it could understand nuanced customer intent and retrieve relevant internal policies and context in real time. The Claude model version tested is not named.

The link to internal systems is a RAG pipeline. RAG stands for Retrieval-Augmented Generation, an approach in which relevant information is retrieved and given to the model to use in its answer. StubHub's pipeline pulls three kinds of material for Claude: real-time knowledge base data, customer details and order context.

StubHub's AI virtual assistant, powered by Claude, handles an increasing share of customer issues end-to-end. It tracks orders, retrieves event information, assists with ticket access and resolves policy questions, and it serves customers in any language around the clock.